**`thinking.block_binding` needs its beta header**

`thinking.block_binding` is the Claude API field that holds `prefix_mismatch_behavior`, the setting for thinking blocks produced before conversation history was edited. It is accepted only under the beta `thinking-binding-controls-2026-08-01`. A request that includes the field without that beta header gets a 400 whose message ends like this:

```
block_binding: Extra inputs are not permitted
```

The header line that has to accompany the field is:

```
anthropic-beta: thinking-binding-controls-2026-08-01
```